`scan_invalid_archive` is a `reason` value on the `content_scan` object of a plugin version in the Claude Plugins API. It accompanies `status` `errored` and means that the content scan refused or could not process the version's archive. The remedy is to change the files and store a new version. Known causes include very repetitive content and a pair of file paths that differ only in letter case, Unicode normalization, or trailing dots and spaces. For such a pair, rename one file. Requests that send the `ce-plugins-2026-09-01` beta receive the value with hyphens in place of underscores.